On ambiguous columns, the `sql-queries` skill in Anthropic's Data Analyst plugin gives Claude a single rule: "Always qualify column names with table alias in JOINs". A table alias is a short name assigned to a table within a query. The skill's own example of common table expressions follows the rule, using `u` for `base_users` and `e` for `events`, both of which have a `user_id` column:

```sql
SELECT
    u.user_id,
    u.plan_type,
    COUNT(DISTINCT e.session_id) as session_count,
    SUM(e.revenue) as total_revenue
FROM base_users u
LEFT JOIN events e ON u.user_id = e.user_id
GROUP BY u.user_id, u.plan_type
```